`limited` is a value of Claude Desktop's `remoteFileDownloads` key (Claude Desktop 5.1231.0 or later), which controls downloads from an SSH host or a Code session in WSL. Under `limited`, users can download three groups of files from the remote session's folders:

* `.pdf`, `.docx`, `.xlsx`, and `.pptx` files up to 25 MiB
* Images up to 10 MiB
* Text files up to 1 MiB